An IT administrator keeps an inventory of the integrations that staff add to Claude. A sales team has asked for a buyer intelligence plugin, and he needs to record how many tools it exposes and how to recognize them by name.

The plugin is the Common Room connector for Claude, and its marketplace listing shows 14 tools. Every name begins with the prefix `commonroom_`, which makes them easy to pick out. Seven of the 14 are:

```
commonroom_get_catalog
commonroom_list_objects
commonroom_create_object
commonroom_update_object
commonroom_create_segment
commonroom_update_segment
commonroom_submit_feedback
```

Three of these names refer to objects (list, create and update) and two refer to segments (create and update). The remaining two are `commonroom_get_catalog` and `commonroom_submit_feedback`. His inventory entry can therefore give Common Room, a count of 14 and the shared `commonroom_` prefix.